**When `programs.cyber.tiers` is reported**

`programs.cyber.tiers`, the map of Cyber Verification Program tiers on a Claude API user profile (beta `BetaUserProfile`), is reported in full or not at all. A response that reports tiers, as retrieving the profile normally does, has a key for every tier, whether or not the tier applies to the profile. A response that does not, such as the list of user profiles, returns `{}`, which does not mean that the tiers are inactive. The `programs` object is absent under `user-profiles-2026-09-04` and earlier beta headers.